**Q: I'm writing my first Agent Skill and it needs to run some command-line stuff. Can a skill do that, and where do the commands go?**

Yes. An Agent Skill can instruct the agent to run shell commands, and you have two places to put them.

The first is the instructions in `SKILL.md` itself. If an existing package does the job, write it there as a one-off command:

```bash
npx eslint@9 --fix .
```

The second is the skill's `scripts/` directory, where you bundle reusable executable scripts and then tell the agent to run them:

```bash
python3 scripts/process.py --input results.json
```

Pick the one-off command when you are calling a ready-made tool with a few flags. Pick a bundled script when you need reusable logic or the command has become hard to get right on the first try.